**Q: How do I ship an update to a plugin our organization already has, and will members get it?**

Use Create Plugin Version, one of the Claude API's beta Organization endpoints. It adds a version to an organization-owned Plugin by uploading the new version's files:

```
POST /v1/organizations/plugins/{plugin_id}/versions
```

The new version becomes the one served to members, unless the Plugin's served version has been pinned. Pinning happens when Update Plugin (`POST /v1/organizations/plugins/{plugin_id}`) is used to change which stored version is served, such as in a rollback. For a pinned Plugin, your upload through the API is stored but does not change what members are served.